A newly deployed profile doesn't change a copy of Claude Desktop that is already running, because it applies only when the app next launches. After that launch, a device whose configuration is managed by an MDM profile, by registry policy, or by the root-owned configuration file on Linux stops showing and stops accepting the self-service route in which users enter an API key or sign in with Claude Console on their own. That route, still available until the relaunch, is the Claude API account sign-in.